The last path segment of an installation-setting write in the Claude Enterprise Plugins API, `{target}`, has two valid forms. The literal `organization` addresses an organization-owned plugin's organization-wide setting, and an ID with the `rbac_group_` prefix, such as `rbac_group_01F3xQqQzXyWvUtSrQpOnMlK`, addresses one group's setting. Any other value gets `400`. Look up group IDs with `GET /v1/organizations/rbac_groups`, which uses the `read:rbac_groups` scope. Setting a preference for a group that the organization cannot see in that list fails with `404`.